The AI Fluency Index report from Anthropic (February 2026) gave sample wording for setting the terms of a collaboration with Claude, which means being explicit about how Claude should interact with you. Its three example instructions were "Push back if my assumptions are wrong," "Walk me through your reasoning before giving me the answer," and "Tell me what you're uncertain about." The report suggested establishing such expectations up front.